**Workspace setup on connection in Claude Tag**

Workspace setup is the point at which Claude Tag holds a settings record for a Slack workspace, giving it an ID in the Claude Tag API (beta, for Claude Enterprise organizations only). It happens when an organization owner connects the workspace. Connecting a Slack Enterprise Grid, which contains multiple workspaces, works differently: up to 200 of the Grid's workspaces are set up, and this happens shortly after the connection.